**We've always scored a machine as zero when its numbers don't come through. Conservative, I figured. Does Claude for Manufacturing's daily-production-report skill do the same for OEE?**

It does not. The skill's OEE reference states the rule outright: "A machine with no data is not a machine at 0% OEE." Scoring a silent machine as 0% overall equipment effectiveness drags the plant average down and, in the reference's words, "invents a maintenance crisis."

The point belongs to the sanity check that every asset in the plan appears in the output. Of the five checks to run before reporting, the reference singles out this one as the most likely to be got wrong. A missing asset gets named as not reported instead of being scored at zero.